The Python SDK's `client.beta.deployments` namespace has a `create` method that sets up a scheduled deployment, a Claude Managed Agents beta feature in which an agent starts sessions on a cron schedule. This call passes a name, the IDs of an existing agent and environment, the initial events and the schedule:

```python
deployment = client.beta.deployments.create(
    name="Weekly compliance scan",
    agent=agent.id,
    environment_id=environment.id,
    initial_events=[
        {
            "type": "user.message",
            "content": [{"type": "text", "text": "Run the weekly compliance scan."}],
        },
    ],
    schedule={
        "type": "cron",
        "expression": "0 20 * * 5",
        "timezone": "America/New_York",
    },
)
```

The agent's ID goes in `agent`, whereas the environment's ID goes in `environment_id`.